**Q: When did Anthropic add a built-in way for a cheaper Claude model to ask Opus for help?**

Anthropic introduced it on April 9, 2026, as the advisor tool on the Claude Platform. At launch it was available in beta. The tool implements what Anthropic calls the "advisor strategy": Sonnet or Haiku does the work as the executor, and Opus acts as an advisor that the executor can consult for guidance. Anthropic's stated aim for the tool was to make that strategy a one-line change in an API call. In practice, a developer declares the tool type `advisor_20260301` in a Messages API request and adds the beta header `anthropic-beta: advisor-tool-2026-03-01`.